The prerequisites for Claude Code on Microsoft Foundry are two required items and one optional tool. You need an Azure subscription that has access to Microsoft Foundry, and you need RBAC (role-based access control) permissions to create Microsoft Foundry resources and deployments. The Azure CLI, installed and configured, is the optional item: it is needed only when you have no other mechanism for getting credentials.